**One-Off SQL Compared with Motley AI's Shared Definitions**

The marketplace listing for the Motley AI plugin sets its approach against one alternative, which is having Claude write one-off SQL, a query composed for a single question. The comparison below follows the listing's own claims.

| Point | One-off SQL | Motley AI |
|---|---|---|
| Basis for an answer | A query written for the question at hand | Shared definitions in a semantic layer |
| Role in the listing | The method that is replaced | The method Claude uses instead |

**What stands behind the Motley answer.** The plugin supplies Claude with a governed semantic layer over the connected business database. That layer consists of shared metric definitions, dimensions and table relationships.

**What the listing says is gained.** Because Claude answers from those definitions and not from one-off SQL, the listing says, numbers stay consistent. It adds that users can see how each number was calculated.

**Which questions are covered.** Users can ask about five kinds of thing: KPIs, trends, comparisons, rankings and breakdowns. Each is computed from the user's governed definitions. A ranking and a trend that both rest on a defined revenue metric, for example, draw on the same definition.

**What happens after the question.** Motley is not limited to single answers. Users can also build documents that combine text, tables and charts. Those documents run on live data and stay up to date.